**Model Tiers Compared: Planning and Pricing a Migration**

The feasibility prompt (`prompts/00-feasibility.md`) of the Claude Code Migration Kit, from the repository anthropics/code-migration-kit-with-claude-code, requires a "Model plan" that tiers models by blast radius.

| Role | Tier | Basis |
|---|---|---|
| Rulebook authorship and amendments | Largest available model | One-time work; every error replicates into every translated file |
| Skeptic reviewers | Largest or mid | Chosen by gap complexity |
| Translation implementers | Mid or small | High-volume work |
| Fixers | Mid | The compiler is the real referee |

The report turns this guidance into a recommended tier per phase for the surveyed repository, each with one line of reasoning. The user makes the final choice at the feasibility gate, and it is not left to a default. Every later prompt, 01 through 06, receives the chosen models through explicit `[model]` parameters.

Implementers, reviewers and fixers also appear in the report's "Cost & duration" section. There the token estimate is driven by file count × review topology × referee price, where the review topology is an implementer, two reviewers and a fixer per unit. The estimate is given in order-of-magnitude bands only. A precise number is forbidden on the grounds that "precise predictions will be wrong and erode trust." Each step then gets estimated wall-clock minutes and active-attention minutes.

Both sections follow the part of the report that applies the kit's six steps to the repository. For each step it says what the step concretely means there and which kit prompt runs it, with blanks filled in from the repository's paths and units of work. If a step needs analysis that can't be done read-only, the filled-in prompt stands as the answer in place of a guess. Cost is either a visible multiplication, units of work × per-unit estimate, or the word unknown.